Under the brief-section-drafter skill in Anthropic's claude-for-legal repository, a cite-check closes with a coverage report. The skill gives this template:

> "Checked [N] of [M] citations. [K] could not be retrieved — verify manually. [J] confirmed. [I] flagged as potential miscitations. [H] flagged as misgrounded (cite exists but doesn't support the proposition)."

A misgrounded citation, as the template defines it, is one that is real but fails to support the proposition it is attached to.